Choosing what to display for a Model Context Protocol (MCP) object that lacks a `title` depends on the object's type. For a `ResourceTemplate`, the client should show `name`, the field otherwise intended for programmatic use. A `Tool` is handled differently in schema version 2026-07-28: before falling back to `name`, the client should check the tool's annotations and prefer the value there when it exists. That preferred value is `annotations.title`.